Suppose a team wants its spend dashboard to label each declined Claude request as charged or free. There is no billing flag in the response to copy, so the label has to be computed. The dashboard checks whether output was generated before the decline; if so, the request was charged. If not, it looks up the refusal's category against Claude Platform's current billed list, which can change. That category is read from `stop_details.category`.